**Comparison: single users, batches and templates in the Zoom Contact Center Users API**

The Zoom plugin for Claude in Anthropic's knowledge-work-plugins repository keeps a table of granular OAuth scopes, the scope strings that Zoom assigns to individual API endpoints, in its file `granular-scopes.md`. For the Contact Center Users API, the table separates work on one profile, work on many profiles at once (batch), and work on user templates.

| Operation | One user | Batch | User template |
|---|---|---|---|
| Create | `contact_center:write:user:admin` | `contact_center:write:batch_users:admin` | `contact_center:write:user_templates:admin` |
| Get | `contact_center:read:user:admin` | none listed | `contact_center:read:user_templates:admin` |
| Update | `contact_center:update:user:admin` | `contact_center:update:batch_users:admin` | `contact_center:update:user_templates:admin` |
| Delete | `contact_center:delete:user:admin` | `contact_center:delete:batch_users:admin` | `contact_center:delete:user_templates:admin` |

Status changes do not line up across the columns. Updating one user's status uses the update scope, `contact_center:update:user:admin`, yet batch updating user status uses the write scope, `contact_center:write:batch_users:admin`, which it shares with batch profile creation.

Listing differs too. User templates are listed with the same scope that gets one, `contact_center:read:user_templates:admin`. Users' profiles are listed with a separate scope, `contact_center:read:list_users:admin`.

A user's skills and queues sit outside all three columns. Assigning skills calls for `contact_center:write:user_skill:admin` and unassigning a skill calls for `contact_center:delete:user_skill:admin`. The two lookups have scopes of their own: `contact_center:read:list_user_skills:admin` for the user's skills and `contact_center:read:list_user_queues:admin` for the user's queues.